A client's portfolio has trailed its benchmark, and a newly promoted adviser is tempted to open the meeting with upbeat market commentary and slip the weak numbers in near the end.

The notes in the `client-review` skill advise against that plan. The skill, which Claude follows to prepare client review meetings, is in the `meeting-prep-agent` plugin of Anthropic's `anthropics/financial-services` GitHub repository. Three of its notes apply here. The first is to know the client before the meeting by reviewing notes from the last one. The second reads "Lead with what the client cares about, not what you want to talk about". The third says that if performance was bad, the adviser should address it directly and neither hide nor spin it.

Following them, he rereads the previous meeting's notes, opens on the client's own concerns and states the shortfall plainly.